# Worked example: a Cloud Storage upload through the self-hosted Agent Proxy

A team runs Claude Code sessions behind the self-hosted Agent Proxy. A script in a session reads from and uploads to a Cloud Storage bucket, using a Google Cloud service account key as its credential.

The upload returns a 403 whose body begins `request refused by the agent proxy, not by Google:`. A service account key is one cause of this error, since the proxy sends the key's access token only on some Cloud Storage JSON API and BigQuery calls. The remainder of the body states the reason and what to do, so the engineer reads it first. The client was using resumable uploads, which the proxy refuses, and she sets it to upload in one request.

Next she checks the key's path prefix. It must name the bucket or project and end in `/`, and uploads need a prefix of their own:

```text
/storage/v1/b/<bucket>/
/upload/storage/v1/b/<bucket>/
```

She notes for later BigQuery work that a prefix doesn't limit the data that a BigQuery job reaches.

A later copy step fails with a 403 whose body includes `operator blocks S3 and Cloud Storage copies`. This message, like `a call that its operator blocks`, comes from the team's own `SELF_HOSTED_AGENT_PROXY_BLOCK_DANGEROUS_CLOUD_CALLS` setting on the proxy. She can use any alternative that the body names or review the types of call that the team blocks.

Finally, the script reports to a host whose credential uses OAuth 2.0 client credentials, and it gets 401 after 401. For that symptom she verifies that the proxy's machine has a direct path to the token URL and that the client secret is still current.